Three test sets sit in the repository of a Claude-powered code-review bot, and the maintainer can only afford to iterate against one. Picking the largest seems safe, but size is not the criterion.

When hill-climbing, meaning repeatedly changing the app and rerunning a fixed eval, the eval or slice to pick is the one with the most signal per token. Three properties identify it:

- The mechanism being tuned actually drives the score. Disabling it and rerunning should cause a real drop.
- Run-to-run variance is low at small rep counts, where a rep is one repeated run. Otherwise a win looks the same as noise.
- The mechanism is inspectable. The maintainer can see why a variant won, for example in a tool-call trace or an artifact the bot wrote and reused.

The maintainer can compare the three sets on these properties before round 1.